Priya runs a small online bookshop and has wired Claude into her site's help widget through the Claude API. The answers are correct but generic. They read like an encyclopedia, while she wants something warm, brief and suited to book lovers. For a week she has been editing replies by hand before pasting them to customers.

What Priya needs is a system prompt. In the Claude API, a system prompt is a piece of guidance that customizes how Claude responds to user input. It shapes Claude's tone, style and approach to match a specific use case, so the output is no longer generic. She writes the guidance once as a plain string and passes it as `system` in Python:

```python
system_prompt = "You are a warm, concise bookshop assistant."

client.messages.create(
    model=model,
    messages=messages,
    max_tokens=1000,
    system=system_prompt
)
```